**Q: I figured that fanning documents out to parallel agents in a Managed Agents workflow run already improves quality. Why bother with a reviewer?**

Parallel reading buys something different. In a Claude Managed Agents dynamic workflow run (beta), where a workflow written by the agent spreads items across many agents, reading in parallel and combining the results gives you speed and coverage. What raises quality is a second agent's review of every item, including the ones the first agent didn't flag.

That review has a cost: about one more agent per item, and every agent in a run uses tokens. Ask for it in the system prompt when a miss is costly, as in an audit or research job. Leave it out when the job should be cheap or fast.